**New to keyboard navigation here. How do I open an artifact from my Claude chat and get into it, and does it depend on the type?**

The keys are the same for every artifact that opens in the current artifact panel, the panel beside your Claude conversation. Tab to the artifact in the conversation and press Return (Enter on Windows) to open it. Tab then walks through the buttons in the panel's header and carries on into the artifact. Shift+Tab brings you back from the artifact to the header. Safari can skip buttons and links on Tab; Option+Tab gets around that. One exception: Tab skips a web page artifact that has no links or buttons.